While reviewing a pull request, a DevOps reviewer sees a Terraform block that lists the Slack channels where Claude is set up. He wonders whether the author forgot to opt in to the beta feature, and how an extra beta flag would be added if one were ever needed.

Nothing is missing. The `anthropic_beta_claude_tag_slack_channels` data source in the Anthropic Terraform provider always sends `experimental-claude-tag-2026-10-21` in the `anthropic-beta` header, with no configuration required.

```hcl
data "anthropic_beta_claude_tag_slack_channels" "all" {
  slack_workspace_id = "T0123ABCD"
}
```

For further values, the data source has an optional `betas` argument, a List of String. Its values are sent in the `anthropic-beta` header in addition to `experimental-claude-tag-2026-10-21` and in addition to the provider's own `betas`. Setting `betas` on the data source therefore adds to the header and replaces neither of the other two.